Ticket machines at twelve ferry terminals include a timetable assistant built on Claude Haiku 5.5 in Microsoft Foundry. Its developer plans to move from Hosted on Anthropic to Hosted on Azure, the hosting option recommended for most workloads, and wants to edit as few settings as possible on each machine.

Switching hosting options requires a new deployment, and it can live in the current Foundry resource or in a new one. That choice decides how much changes:

| Where the new deployment goes | What the application must update |
| --- | --- |
| Same Foundry resource | Only the deployment name in `model`; endpoint URL and authentication are unchanged |
| New Foundry resource | The deployment name, plus the endpoint and credentials |

For the ferry machines, reusing the resource reduces the rollout to one value. The old deployment is deleted after traffic has moved.